**Q: Looking at skill activity from the Compliance API, how can I tell a member's own skill apart from one that belongs to the whole organization?**

Read the `scope` field, which says whether the skill is the member's own or the organization's. Its values are `"personal"`, `"organization"` and `"unspecified"`. In the `GET /v1/compliance/activities` feed, `scope` appears on three skill activities: `claude_skill_created`, `claude_skill_deleted` and `claude_skill_replaced`. The same three also have an `owner_user_id` string. Both fields are optional and nullable, so allow for missing and `null` values as well as `"unspecified"`. The enabled, disabled and security scan activities for skills have neither field. Skills that work as plugins are recorded under `claude_plugin_*` activities rather than these types.